The `default` segment in a Claude Managed Agents trace address stands for the Default workspace. A session's trace is at `https://platform.claude.com/workspaces/default/agents/sessions/{session.id}`, where the last part is the session's ID. If the API key is not in the Default workspace, `default` must be swapped for the workspace ID. This Python line prints the link for a `session` returned by `client.beta.sessions.create`:

```python
print(f"Trace: https://platform.claude.com/workspaces/default/agents/sessions/{session.id}")
```